Image resolution for computer use on Claude Opus 4.8 has two suggested tiers. Internal computer use testing shows that 1080p images give a good balance of performance and cost. For workloads that are particularly cost-sensitive, 720p and 1366×768 are cheaper choices whose performance remains strong. Neither tier is guaranteed to be ideal for every agent that operates a computer from screenshots, so test the options on your own use case before settling on one.